At a university research lab, Kwame inherited the administration of the group's Claude API organization. His predecessor's notes give the ID of one service account. He wants to look at that one account and then change it.

The Claude API addresses a single service account by putting its ID in the path, shown here as `{service_account_id}`. Retrieving the account is a `GET`:

```
GET /v1/organizations/service_accounts/{service_account_id}
```

Updating it goes to the same path with `POST`:

```
POST /v1/organizations/service_accounts/{service_account_id}
```

Neither call accepts an Admin API key. Kwame has to authenticate with an OAuth access token that has the `org:admin` scope, which comes from running `ant auth login --scope org:admin` or from a workload identity federation rule.